**Case study: one application, four changes, different coverage**

A company summarizes support tickets with Claude and has Access Transparency enabled for its workspace. The feature logs an `anthropic_access` event in the Compliance API Activity Feed whenever Anthropic personnel view covered content. Each change below affected whether such an event would be written.

**Before enablement.** The application had been calling the Messages API for weeks. Those older requests, still in the retention window, might generate events if accessed, but Anthropic does not guarantee it. Dependable coverage dates from enablement, and content can take up to 2 hours after that point to become covered.

**Ticket text in the request.** On the Claude API at `api.anthropic.com`, coverage includes prompts, completions, and data embedded directly in API inputs. Tickets pasted into the request body were covered. Developers who ran Claude Code with an API key were covered too, because that traffic counts as Claude API traffic.

**A move to bulk processing.** The team shifted overnight summaries to the Message Batches API and began uploading attachments through the Files API. The hostname stayed the same, yet both APIs are excluded from Access Transparency, just as they are from zero data retention (ZDR). Human access to that content generates no events.

**Prompt tuning by hand.** An analyst tried prompt variants in the Playground in the Claude Console and later in claude.ai under a Claude for Enterprise seat. Neither surface is covered, and Claude for Work is not either. A contractor's personal subscription fell outside as well, since the consumer plans (Claude Free, Pro, Max, Ultra) are not eligible.

After these changes, the feed reflected only the daytime Messages API calls and the Claude Code sessions made with an API key.